Vibe.co, the self-serve streaming TV platform, lets a user who has connected it to Claude request a campaign in plain language. The example in its Claude marketplace listing is: "Create a retargeting campaign for my California site visitors at $200/day, optimized for purchases." Claude responds by drafting the budget, schedule, audiences and channels, and it attaches the user's creatives. The user then reviews the draft and publishes when ready.